Five levels, with chat Q&A at one end and department-wide plugins at the other, make up a model of how far an organization's adoption of Anthropic's desktop agent has matured. This maturity model is one of the items in the deployment guide that Anthropic announced in April 2026 for Claude Cowork.